An engineering director at a ticketing company added release checks to Claude Code last quarter. Leadership now asks whether they work and whether they slow people down, and all she has is hallway opinion.

Her checks are Claude Code hooks used as approval gates: scripts that run before Claude acts and can allow the action, ask for confirmation or block it. Two measures apply to them.

The leading indicator is the time spent waiting on each approval gate. Permission decision events carry timestamps once OpenTelemetry events are exported, which takes `CLAUDE_CODE_ENABLE_TELEMETRY` and `OTEL_LOGS_EXPORTER`. Builds released before mid-November 2026 leave no such record when a managed hook refuses a direct tool call.

The lagging indicator is gate violations reaching production, compared before and after the hooks were introduced. Those numbers come from the incident tracker.